Every hour of a long board meeting, a minutes-taking copilot trims its conversation: its own code writes a recap, deletes the early turns and sends the recent ones unchanged. Those recent turns still carry Claude's `thinking` blocks, and the history before them is now different.

The Claude API's preserved-thinking prefix check fails a replayed block whose preceding conversation changed. When your own code summarizes or cuts older turns, there are two documented remedies. One is to remove the thinking blocks from the turns you keep. The other is to send the `thinking-binding-controls-2026-08-01` beta header and add this to the `thinking` object:

```json
"block_binding": {"prefix_mismatch_behavior": "drop_block"}
```

A planned drop after your own summary is a recognized use of `"drop_block"`. It differs from leaving the setting on to hide an edit that the code keeps making.